`claude plugin marketplace remove` with `--json` removes a plugin marketplace from Claude Code and reports the result as one JSON object on the last line of stdout. For a marketplace named `your-marketplace`, the command is:

```bash
claude plugin marketplace remove your-marketplace --json
```

It prints:

```json
{"command":"marketplace-remove","outcome":"ok","marketplace":"your-marketplace","message":"Successfully removed marketplace: your-marketplace"}
```

The `command` field identifies the subcommand, `outcome` shows success, `marketplace` names what was removed, and `message` gives the readable description.